A technical writer, Colette, built a shortcut in Claude Code that checks documentation pages. Colleagues forget what to type after it, she wants it to run on a particular model, and she would like to point it at a file without spelling out the whole request.

Her shortcut is a custom slash command, and three Claude Code releases improved slash commands in the ways she needs. Version 1.0.54 added `argument-hint` to the frontmatter of custom slash commands, the metadata block at the top of the command file, so Colette can give a hint about the expected argument. Version 1.0.57 added support for specifying a model in slash commands. Version 1.0.70 added support for @-mentions in slash command arguments, so a colleague can @-mention the page to check as the argument.